Inside one Kubernetes pod, a comic-book translation app needs a continually refreshed Idira token to call Claude, and its developer doesn't want the token written to disk.

With Idira Secure Workload Access (SWA) and Workload Identity Federation for the Claude API, spiffe-helper does the refreshing. It fetches the JWT-SVID, SWA's short-lived identity token, from the SWA Agent and writes it to a file. Add it as a sidecar container that runs `spiffe-helper -config helper.conf` under the same user as the app. Mount `helper.conf` into the sidecar's working directory; a ConfigMap is one way.

For storage, define an `emptyDir` volume with `medium: Memory` and mount it at `/run/swa-agent/anthropic` in both containers, the sidecar and the application. Keep the token file readable by the workload alone, since any reader can call the Claude API as that workload.